Claude for M365 is subject to an Office limit on range reads: Office reads at most 5,000,000 cells from one range. A read larger than that can fail. The limit also applies at the level of a whole worksheet, because a single Excel sheet with more than 5 million cells is beyond what one Office read can cover.